Five Etsy media tasks each have a dedicated skill in one Claude marketplace plugin. Videos are handled by add-listing-videos, photo uploads by bulk-upload-photos, audits of missing media by find-photo-gaps, the lead image and descriptions by main-photo-and-alt-text, and variation pictures by photos-for-options. All five belong to the plugin Bulk Photo & Video Upload for Etsy.